### Separate deprecation lists for Sonnet, Opus and Haiku?

**Question.** I figured each Claude family has its own end-of-life list, so I went looking for the Sonnet one to check on Claude Sonnet 5.5. I can't find it. What am I missing?

**Answer.** What you want is a page shared by all the families. Claude Platform's Model deprecations page, at https://platform.claude.com/docs/en/about-claude/model-deprecations, reports the lifecycle status of every Claude model, and Claude Sonnet 5.5 is one of them. Its status is Active (legacy): the model is still available, but you should consider migrating to Claude Sonnet 5.6, the current Sonnet model. If your app also calls Claude Opus 5.6 or Claude Haiku 5.5, their status is on that page too, along with retirement commitments.